Two engineers at a boutique hotel group have been asked for a booking assistant and have nothing built yet. Their plan lists several jobs: create the project, add capabilities one by one, test it, and decide what to do with an older chatbot that still answers guests.

The Claude Code plugin that ships with Claude for commerce, the open-source blueprint for shopping and merchant agents, has four commands that cover the path from nothing to a tested agent:

- `/scaffold-commerce-agent` creates a shopping agent, a merchant agent, or both.
- `/add-commerce-flow` adds one flow to an existing agent.
- `/author-commerce-evals` builds an eval suite, meaning a set of test cases for the agent.
- `/review-commerce-agent` compares an agent you already run with the reference.

The first three match the team's new build, and the fourth suits the older chatbot. Installation instructions are in the README at github.com/anthropics/commerce-agents.